**Contributor guide excerpt: local setup for a Ruby app that calls Claude**

**Dependency.** We use the Anthropic Ruby SDK, the gem called `anthropic`.

```bash
gem install anthropic
```

```ruby
require "anthropic"

client = Anthropic::Client.new
```

**What Ruby offers.** The gem covers the Claude API. Its tool runner, `client.beta.messages.tool_runner()`, is in beta. The Agent SDK is not yet available for Ruby, so please don't open tickets that depend on it.

**Credentials.** Leave the constructor empty. The client finds credentials in your environment, from any of these:

- `ANTHROPIC_API_KEY`
- `ANTHROPIC_AUTH_TOKEN`
- a profile created by `ant auth login`

**If your key spans workspaces.** A key that isn't scoped to one workspace has to name one, and it does so per request. Each `create` call carries the ID:

```ruby
client.messages.create(
  model: :"claude-opus-5-6",
  max_tokens: 16000,
  workspace_id: "wrkspc_...",
  messages: [{ role: "user", content: "What is the capital of France?" }]
)
```

**If you signed in with `ant` and work in Claude Code.** Through at least version 2.22.0 the gem never renews a sign-in, so 401 errors start after the `expires` time shown by `ant auth status`. Do the renewal yourself by typing this at the Claude Code prompt:

```
! ant models list
```

Type `! ant auth login` if that command fails. Don't hand the job to Claude Code: with the Bash sandbox on, its own run of the command can't save the new token, and you may then have to sign in again.